Merchant agent approvals in Claude for commerce, Anthropic's open-source blueprint for shopping and merchant agents, happen outside the conversation, and each runtime has its own mechanism. On the Messages API path the operator clicks a button in the merchant portal. On the Claude Agent SDK path the operator answers a confirmation prompt in the console. On Claude Managed Agents, the apply tool carries an always-ask permission policy. A staged change, meaning a proposed write that has not yet taken effect, stays unapplied until a person uses one of these mechanisms. An approval written as a chat message approves nothing.